**Q: I'm curious whether these models ever catch things in research that others miss. What's the story with Rakuten Medical and Claude?**

It comes from a customer testimonial on Anthropic's Claude Platform page. The customer asked Claude Fable 5.1 to review a clinical research project for Rakuten Medical that three other frontier models had signed off on. According to the testimonial, Fable 5.1 found a gap none of them had seen and insisted on testing it further. It then proposed a completely new hypothesis, "turning a dataset we had written off into a new research direction in one afternoon." The speaker said it was the first time a frontier model like Claude had empowered them to explore new research in this way.